Three settings, `max_uses`, `citations` and `cache_control`, are missing when Claude retrieves pages as part of the Managed Agents agent toolset, where that ability is on by default. A developer moving between products should also expect the reverse default on the Messages API: the request itself has to list the tool in its `tools`. In both Claude Platform products the feature is the web fetch tool, `web_fetch`.